**Do people log in inside the little Claude side panel in Word? Trying to work out what our proxy needs to allow.**

No, sign-in for Claude for Microsoft 365 in Claude for Government (early access) takes place in the user's default web browser rather than in the pane. Browsers on each device must therefore reach three destinations: your Claude for Government host, the Claude for Government sign-in service, and your agency's identity provider. The sign-in service is a separate host, and your Anthropic representative provides it. These are the same hosts that Claude Desktop sign-in needs, so an agency that already allows Claude Desktop sign-in can check against that same list.